# Code review: an image request to Claude in Python

A developer submitted this call, written with the Anthropic Python SDK:

```python
with open("circle.png", "rb") as f:
    data = base64.b64encode(f.read())

message_list = [{"role": "user", "content": [
    {"type": "image", "source": {"type": "base64", "media_type": "image/jpeg", "data": data}},
]}]
response = client.messages.create(model="claude-opus-5-5", max_tokens=2048, messages=message_list)
print(response.content[0].text)
```

**Comment 1: finish the encoding.** Opening the file in binary mode and calling `base64.b64encode` are both correct. The `data` field takes a base64 string, so add `.decode("utf-8")` to convert the encoded result.

**Comment 2: match the media type.** The file is a .png, which pairs with `image/png`. The value `image/jpeg` belongs with .jpg files.

**Comment 3: decide where the question lives.** A user message may consist of an image block alone. In the Claude Cookbook vision notebook (May 8, 2024, model name `claude-opus-5-5`), however, a circle image with no question on it and no text prompt drew only a description of the picture. Unless a description is the goal, write the question on the image or add a text block.

**Comment 4: don't read by position.** `response.content[0]` assumes that the first block is text, but a Claude response may open with a thinking block. Filter on `block.type`.

Revised version:

```python
import base64
from anthropic import Anthropic

client = Anthropic()

with open("circle.png", "rb") as f:
    data = base64.b64encode(f.read()).decode("utf-8")

message_list = [{"role": "user", "content": [
    {"type": "image", "source": {"type": "base64", "media_type": "image/png", "data": data}},
    {"type": "text", "text": "Which shapes are in this diagram?"},
]}]
response = client.messages.create(model="claude-opus-5-5", max_tokens=2048, messages=message_list)
print("".join(block.text for block in response.content if block.type == "text"))
```